**Must existing customers type their old password the first time they use Sign in with Claude? Our designer wants to skip that screen.**

Not when the address is verified. During this beta flow, if the ID token's `sub` claim is new to you, an account already has its email address, and `email_verified` is `true`, use that account without asking for a login. The login is required only when the address matches and `email_verified` is absent.

If no account has the address, there is nothing to log in to. Show your privacy policy and your own terms first, and create the account after that.

Both paths finish with the same two actions in order: save the `sub` on the account, then start your own session for the user.